**Q: Can the corporate-legal integration-management skill run our IT migration and HR integration after an acquisition too?**

It cannot. The integration-management skill in Anthropic's corporate-legal plugin states that it does not manage business integration workstreams, and it names IT, HR, finance and real estate as the ones it means. Its role there is narrower: it tracks legal's touchpoints in those workstreams and flags when legal input is needed. Ownership of each workstream stays with the business function. What the skill does manage is the legal workstream after closing, meaning consents, contract assignments, entity rationalization, IP recordals and purchase agreement obligations.